**I'm new to Claude Code. I'd love the status line to show something more useful. Is there an easy way to set it up?**

Use the `/statusline` command, which configures Claude Code's status line. It works in two ways. You can type a plain description of what you want after the command name, and that text becomes the request. Or you can run `/statusline` with no arguments at all, in which case the status line is auto-configured from your shell prompt.

```
/statusline
```

The bare form above suits you if your shell prompt already displays what you care about. Write a description when you want something different from it.